**I added a context timeout, so why is streaming still "required"?**

*My Go code wraps the call in `context.WithTimeout`, yet I keep getting `streaming is required for operations that may take longer than 10 minutes`. What clears it?*

A timeout on the context has no effect on this Anthropic Go SDK check for non-streaming Messages requests. Two things do. The recommended one is switching to `client.Messages.NewStreaming()`. The alternative is passing `option.WithRequestTimeout()` directly to the client or the request:

```go
client := anthropic.NewClient(
	option.WithRequestTimeout(30*time.Minute),
)
```

Any non-zero duration prevents the error, so pick one long enough for the response. This route has limits: an idle connection can still drop, and the default HTTP client still waits at most 10 minutes for response headers.